**Case study: "Why did praise and a complaint land in the same queue?"**

A developer copied Anthropic's example ticket routing prompt into a prototype on the Claude API. A colleague reviewing it objected that a grateful customer and an angry one would be sent to the same team.

The prompt does this by design. Among its sample tickets is a family's note thanking staff for their compassion during a funeral. Another comes from a customer who cannot reach account information because ad pop-ups fill the screen. Both are labeled `Support, Feedback, Complaint`, one combined category. The prompt also tells Claude that only one intent (category) may apply to a request and that it should give the most applicable one.

Underneath the objection was a question about categories. Ticket routing is classification: Claude examines a ticket's content and sorts it into categories defined beforehand. Those categories can be based on issue type, urgency, required expertise, or other relevant factors. A team that wants praise separated from complaints defines different categories, and the metaprompt recipe in the Claude Cookbook can have Claude produce a first draft of the new prompt.

The colleague also wanted to see how Claude reached particular labels. The developer added this setting to the request:

```text
thinking: {"type": "adaptive", "display": "summarized"}
```

With it, the `thinking` blocks of the response carry a summary of how Claude got to the classification. The developer added one caution for the review: a response may come back without any `thinking` block, because Claude can skip thinking on a simple ticket.